**Where did the push for native agents in Notion come from? Curious whether users were actually asking for it or whether the company decided on its own.**

Notion's customers made the case, according to Anthropic's case study. A demo showing agents working on a kanban board went viral, and afterward customers began building their own integrations. They rigged together webhooks and custom servers to get Claude running inside Notion. Eric Liu, Product Manager at Notion, described what the company took from this: "We saw that customers were willing to jump through hoops to have a native experience of agents within Notion, and Claude was the one people wanted most." Claude Managed Agents then gave Notion a way to offer that experience natively.